The wait tool becomes callable in any response as soon as it's listed in `tools` on the Claude Messages API. It exists for async tools, where Claude pauses until a slow call's result arrives, but Claude can call `wait` even when no call is running. Answering these calls is your application's job. Each one arrives as a `tool_use` block in a response whose `stop_reason` is `tool_use`:

```json
{ "type": "tool_use", "id": "toolu_02", "name": "wait", "input": { "timeout_seconds": 120 } }
```